To attribute Claude API traffic to a particular customer of your product, you register that customer a single time and then include the resulting identifier on each request you make on their behalf. Nothing you provided about the customer, such as a name or metadata, is held in the identifier itself. The record you create is a user profile, and its opaque, Anthropic-assigned ID begins with `uprof_`.